**Q: Skill or MCP server? Give me a one-line test.**

Anthropic's article "Extending Claude's capabilities with skills and MCP servers" (December 19, 2025) supplies one: "If you're explaining how to do something, that's a skill. If you need Claude to access something, that's MCP." MCP stands for Model Context Protocol, which connects Claude to third-party tools. A skill is procedural knowledge that teaches Claude how to carry out a task. To apply the test, look at what is missing. Letting Claude search a Notion workspace is access, so it calls for an MCP server. Telling Claude which pages to pull and how to format a meeting prep document is explanation, so it belongs in a skill.